Sofia is building a review screen for managers at a game studio. Each card should show who wants more Claude usage, when they asked, and how near their cap they are. Her prototype crashes on decided items because the spending figures are missing.

The Claude Enterprise Admin API, in public beta for Enterprise plans with usage credits enabled, models each ask as a SpendLimitIncreaseRequest. It has `type` `"spend_limit_increase_request"`, an `id` prefixed `slir_`, `created_at`, and a `status` of `pending`, `approved` or `denied`. The `actor` is the `user_actor` who submitted it, while `resolved_at` and `resolved_by` are both `null` while the request is pending. The figures come from `spend_summary`, the requester's live effective limit and period-to-date spend. That field is always `null` once the request is resolved, and it may be `null` on a pending request if it couldn't be computed. Sofia's screen must handle both cases.